**`mouse_move` (Claude Messages API browser toolset)**

`mouse_move` belongs to the browser toolset in the Claude Messages API. It moves the pointer to a viewport coordinate, a point in the browser viewport, and does not click there. `BrowserMouseMoveInput` is the type of its input, while `BrowserMouseMoveToolUseBlock` is the `"tool_use"` block that represents a call to it. Three of that block's fields are:

```
BrowserMouseMoveToolUseBlock
  input: BrowserMouseMoveInput
  name: "mouse_move"
  toolset_name: "browser"
```